**The report came back fine, no error. Could it still cover the wrong dates?**

Yes, and Anthropic's Claude for Financial Advisors plugin warns about exactly this. Its rules for portfolio systems that run reports but return no structured holdings (`partials/rules/report-only-systems.md`) note that a report's parameters can arrive with a date range already filled in. That default is not the period being worked on. If it is passed through unchanged, the system produces a report for some other window, and the call still succeeds, so nothing signals that the period is wrong. For that reason the rules tell Claude to set the start and end itself before running the report.